After each history recap, Ingrid's support agent no longer shows which team received which ticket, and her shift leads depend on that record.

Her agent uses SDK-based context compaction, where `tool_runner` in the Anthropic Python SDK (0.74.1 or later) replaces the history with a summary. The `summary_prompt` key of `compaction_control` supplies a custom prompt that guides how the summary is written, which helps when specific information must survive. The Claude Cookbook of November 24, 2025 gives this customer service example:

```python
compaction_control={
    "enabled": True,
    "summary_prompt": """You are processing customer support tickets from a queue.
Create a focused summary that preserves:
1. **COMPLETED TICKETS**: For each ticket you've fully processed:
- Ticket ID and customer name
- Issue category and priority assigned
- Team routed to
- Brief outcome
2. **PROGRESS STATUS**:
- How many tickets you've completed
- Approximately how many remain in the queue
3. **NEXT STEPS**: Continue processing the next ticket
Format with clear sections and wrap in <summary></summary> tags."""
}
```

It asks to keep completed tickets, progress status and next steps, which covers Ingrid's routing record. On Opus 4.6, server-side compaction is recommended.